**Q: While building the Canvas developer key for Claude for Education, I skipped past Additional Settings because I figured nothing in there needed touching. Was that right?**

Not quite. One setting in there is part of the Claude LTI setup. In the Claude LTI Developer Key form in Canvas LMS, open **Additional Settings** and toggle **Privacy Level** to **Public**. This step comes after you enter the key name, title, description and URLs, and before you configure Placements and click "Save." The Claude LTI is the LTI 1.3 integration that connects Canvas to Claude for Education, and the developer key is the first of its three setup stages.